**When a request fails during compaction**

Suppose a Messages API request fails while the Claude API is compacting its context. The OpenTelemetry trace records the request's error type on the compaction span itself, in the `error.type` attribute of `anthropic.compaction`. Queries built on this attribute cover only Messages API traffic: the API also emits `anthropic.compaction` spans for Managed Agents sessions, but `error.type` never appears on those.